The Citations feature ties Claude's statements back to your documents. When Claude answers a question about documents that you provide, it cites the exact passages that support each claim. The reference is made at the level of the passage, so a reader can go to the specific text behind a statement and compare it with the answer. Citations is a Claude Platform feature.